**When my backend turns away a request for a Zoom operation, which status should it send? I keep mixing up 401 and 403.**

The partner-built Zoom plugin for Claude answers this with a decision flow in its authorization-patterns reference, offered as a pattern for your own application. Problems with the token's presence or validity get a 401, while missing scopes or missing resource access get a 403:

| Failed check | Response |
|---|---|
| No token present | 401 Unauthorized |
| Token not valid | 401 Invalid Token |
| Token missing required scopes | 403 Insufficient Scope |
| No resource access | 403 Forbidden |

The checks run in that order, so a request receives the response for the first check that it fails.